An Enterprise Admin API key starts with `sk-ant-api01-` and carries the scopes that were selected when it was created. If every scope it holds is a Claude Compliance API scope, it also goes by the name Compliance Access Key. A Console Admin API key is a separate type that starts with `sk-ant-admin01-`. Its Compliance API scopes depend on when the key was created: the Activity Feed scope `read:compliance_activities`, for example, comes with a key created while the Compliance API is on for the organization.